**Q: Warning says `canUseTool will not be invoked: permissionMode 'bypassPermissions'`. I need my checks to run anyway. How?**

That text begins the `CLAUDE_SDK_CAN_USE_TOOL_SHADOWED` warning in the TypeScript Claude Agent SDK when this setting is the cause:

```typescript
permissionMode: 'bypassPermissions'
```

In that mode Claude Code approves calls at the permission mode step, apart from the actions no mode auto-approves, so the approved calls don't reach your `canUseTool` approval callback. To check them, put the callback's checks in a `PreToolUse` hook, which runs for those calls too. Hooks are the first step of permission evaluation, and a hook can deny a call outright.